**Account deletion in consumer Claude is permanent**

Account deletion for a consumer Claude account (Claude Free, Pro or Max, including such accounts when used with Claude Code) is a permanent action. After the account is deleted, the user no longer has access to saved chats. Anyone about to click "Delete Account" on the Account page in Settings should treat the step as final and decide beforehand whether any past conversations are still needed.